When the launch-review skill of the product-legal plugin (from Anthropic's claude-for-legal repository) finds an AI component in a launch, it gives Claude two instructions. The component is flagged, and a triage command is run alongside the walk through the review framework:

```
/ai-governance-legal:use-case-triage [feature]
```

The purpose of the flag is that the AI part of the review is never skipped, even if the PRD (product requirements document) is vague.